**Starting one actual job**

Fatima, a developer at a translation agency, has described her Claude assistant and set up the sandbox that it should work in. Both calls returned IDs, yet she has nothing that represents a single piece of work, and she isn't sure how the two parts get joined.

The missing piece in Claude Platform's managed agents (agent loops run on Anthropic's infrastructure) is the session: a single run of an agent inside a certain environment, and the unit of work. In the Python SDK, with `agent` and `environment` holding the objects returned by `client.beta.agents.create` and `client.beta.environments.create`, she writes:

```python
session = client.beta.sessions.create(
    agent=agent.id,
    environment_id=environment.id,
    title="Count lines demo",
)
```

The agent's ID goes in `agent`, while the environment's ID goes in `environment_id`. The `title` is optional. Afterward, Fatima uses `session.id` to open the event stream and then send her first message.